**Briefing: how a FHIR server describes itself and its errors in the `fhir-developer` skill**

**Background.** The GitHub repository anthropics/healthcare holds Anthropic's Claude for Healthcare plugin. Its `fhir-developer` skill includes `references/resource-examples.md`, which gives complete sample JSON for eight common FHIR R4 resources: Patient, Observation (vital signs), Encounter, Condition, MedicationRequest, Medication, OperationOutcome and CapabilityStatement. The plugin is experimental, is provided as-is for evaluation against test/sandbox systems, and is not validated for clinical use. This briefing covers the last two resources.

**CapabilityStatement.** This is the resource that the `/metadata` endpoint returns. The sample sets `kind` to `instance`, `fhirVersion` to `4.0.1` and `format` to `["json"]`. Its `rest` entry has `mode` `server` and lists a Patient resource with the interactions `read`, `create`, `update`, `delete` and `search-type`. Three search parameters follow: `name` (string), `identifier` (token) and `birthdate` (date).

**SMART on FHIR security.** The same `rest` entry has a `security` object. It names the service with the code `SMART-on-FHIR`, and an `oauth-uris` extension nests the `authorize` and `token` endpoints, each as a `valueUri`:

```json
"security": {
  "service": [{"coding": [{"system": "http://terminology.hl7.org/CodeSystem/restful-security-service", "code": "SMART-on-FHIR"}]}],
  "extension": [{
    "url": "http://fhir-registry.smarthealthit.org/StructureDefinition/oauth-uris",
    "extension": [
      {"url": "authorize", "valueUri": "https://auth.example.org/authorize"},
      {"url": "token", "valueUri": "https://auth.example.org/token"}
    ]
  }]
}
```

**OperationOutcome.** The reference assigns this resource to all error responses. Each entry in its `issue` array has `severity`, `code` and `diagnostics`. The sample for a missing resource reads:

```json
{
  "resourceType": "OperationOutcome",
  "issue": [{
    "severity": "error",
    "code": "not-found",
    "diagnostics": "Patient/999 not found"
  }]
}
```